A folder of logs that arrives as one compressed download can go to an agent in that form. With Claude Managed Agents (beta), the developer uploads the single file and mounts it in the session's sandbox, with no extraction on the developer's side. The agent can do the unpacking itself by using bash. This is the platform's support for archives, a file category that includes `.zip` and `.tar.gz`.